While debugging a reporting script for a podcast network, a developer sees the show name from a chat label spelled out in the request logs and would rather leave it out. In Claude Platform's usage and cost reports (beta, header `analytics-usage-cost-2026-08-24`), chat and session tags, addressed as `claude_apps`, share the request log rule of project tags: a filter's keys and values are in the URL. The way around it is to drop the filter, group by the tag within the grouping limits, and read the rows for the wanted value:

```
group_by[]=tags.claude_apps[show]
```

The key `show` still appears in the URL. Other project tag rules carry over too. Values are case-sensitive while keys aren't, a request can filter by up to 20 tag values, and a parent organization's key gets a `400` error when grouping or filtering by tag.